When a promisee has actually relied on a promise to its detriment, a baseline analysis asks three more questions. Was the promise clear and unambiguous? Was the reliance reasonable and foreseeable? Can injustice be avoided only by enforcing the promise? Those four points, attributed to Restatement (Second) of Contracts § 90 and subject to confirmation against the law of the user's jurisdiction, make up the promissory estoppel template that the claim-chart skill uses in Anthropic's claude-for-legal repository.